# Decision guide: traditional tool calling or Programmatic Tool Calling?

Two ways of using tools with the Claude API differ in where tool output goes. In traditional tool calling, results travel through the model's context. In Programmatic Tool Calling (PTC), Claude writes code that calls the tools inside the code execution environment and processes their output there. The comparison below follows a Claude Cookbook tutorial from November 24, 2025, which tested both on a mock team expense API with `claude-sonnet-4-6`.

**What does traditional tool calling offer?** It can sometimes batch several operations into one turn. The price of that batching is that all raw data the tools return passes through the model's context.

**What does PTC cost?** Possibly some extra API calls. The tutorial noted that its PTC agent might need more of them because the code written under PTC was more structured and sequential. One example was keeping the step that fetched expenses apart from the step that checked budgets.

**Which effect is larger?** The tutorial concluded that PTC's token savings far outweigh the minimal rise in round trips. In its comparison, the traditional agent consumed 110,473 tokens and the PTC agent 15,919, a reduction of 85.6%, while elapsed time fell by 1.4%.

**When is the case for PTC strongest?** The advantage shows most with large, metadata-rich datasets, such as expense records that carry receipt URLs, approval chains and merchant details. PTC also helps with third-party APIs and tools that you cannot modify, because Claude's code can remove irrelevant content before it reaches the context window.